Pressed for time, a developer at a music-streaming startup needed example inputs and answers for a song-mood tagger on the Claude API. She pasted six rows from the test answer file into the prompt, and the test score jumped overnight.

This is label leakage: the expected answer, or a near-paraphrase, is visible to the model while it is being evaluated. Few-shot examples (sample input-answer pairs placed in the prompt) assembled by copy-pasting from the golden set, the eval's reference answers, are a common cause. An eval audit checks every place the model can see:

- the prompt
- the few-shot examples
- the system message
- tool descriptions
- any file that an agent can read

She replaces the six rows with songs that are absent from the golden set, then searches the other locations for each expected answer and for close rewordings of it.